The support lead at a software company is worried that an assistant might quote last year's refund procedure to his agents, or make up a step that never existed. He wants answers that come from the material his company has actually checked.

Guru's listing in the Claude marketplace addresses this concern. According to Guru, its MCP Server, the component that links Guru to Claude, connects Anthropic's Claude to a company's trusted knowledge layer. The stated purpose is that "every AI answer is grounded in verified, permission-aware information—not outdated docs or hallucinations." This is Guru's own claim about its product. It names two qualities of the information Claude draws on, that it is verified and that it is permission-aware, and two things Guru says it avoids: stale documents and invented content. The support lead can add it from claude.com/marketplace/plugins/guru.